`safety_review` and `policy_violation_investigation` are the investigation values of the `reason_code` field in Access Transparency, the Claude Platform feature that logs Anthropic personnel's access to customer content on the Compliance API Activity Feed. The first marks content that was viewed during a usage-policy or safety investigation. The second marks content that was preserved during a Trust and Safety policy-violation investigation. Both belong to a closed set of codes, and Anthropic has committed to updating its Access Transparency page if a new code is ever introduced.